Claude plugins, which are bundles of files that teach Claude a particular job, are stored on the user's account when the user adds them in Claude on the web or in Claude Desktop. Since the plugin belongs to the account, it follows that person into Claude Code too. This account-level saving describes plugins the individual adds. Plugins that an organization distributes to its members are handled differently and usually come from a private marketplace that an admin manages.